**`skills.s3_mount`**

`skills.s3_mount` describes a folder of skills held in S3 for a Managed Agents agent on Amazon Bedrock. It appears in the `anthropic_beta_bedrock_agent` data source of the Anthropic Terraform provider and has three fields, all read-only strings. `mount_path` says where the folder is mounted in the sandbox, `region` is the AWS Region of the bucket, and `s3_uri` is the S3 folder itself.

```
skills.s3_mount.mount_path  (String)
skills.s3_mount.region      (String)
skills.s3_mount.s3_uri      (String)
```